# How to test OAuth discovery documents for a Claude connector with curl

These steps are for developers whose MCP server requires sign-in and is used as a connector in Claude on claude.ai or the desktop app. Before connecting, Claude fetches metadata documents that describe your OAuth setup, and you can request the same documents yourself.

**1. Send three requests from a public network.**

```bash
curl -i https://your-server.example.com/.well-known/oauth-protected-resource
curl -i https://your-server.example.com/.well-known/oauth-authorization-server
curl -i https://your-server.example.com/.well-known/openid-configuration
```

If the authorization server runs on a different host than the MCP server, aim the first request at the MCP server and the other two at the authorization server's issuer host.

**2. Add the path if your endpoint has one.** For an endpoint at `https://your-server.example.com/mcp`, the protected resource document is requested at `/.well-known/oauth-protected-resource/mcp`.

**3. Read the first response.** The protected resource metadata, defined by RFC 9728, should come back as `200` with valid JSON. When Claude can't read it, Claude assumes that your MCP server's origin is the authorization server. The browser is then sent to `/authorize` on your MCP host, where no sign-in page exists, and sign-in fails.

**4. Read the other two responses together.** Only one has to succeed. Claude asks for `/.well-known/oauth-authorization-server` (RFC 8414) first and uses `/.well-known/openid-configuration` (OpenID Connect Discovery 1.0) as its fallback. A `404` from one path is expected as long as the other returns `200`. That pattern is normal with most hosted identity providers, among them Auth0, Okta, Microsoft Entra, Keycloak, and Supabase Auth, which serve only `/.well-known/openid-configuration`.